A tabletop game master bot sees the same pattern on every turn of one campaign: the first model declines, and a backup answers. The developer would like that campaign to stay with the backup, without affecting other players.

`BetaFallbackState` does this. It belongs to the Claude SDKs' client-side refusal fallback middleware (beta), which retries refusals on an ordered list of entries. The state records the position of the entry that took over, and any request sharing it begins there. In Python:

```python
state = BetaFallbackState()  # one per campaign

with state:
    ...  # this campaign's beta Create a Message calls
```

Create one state per conversation. A wider scope also works when its requests should move together, such as all chats in one game server. TypeScript passes it through the `fallbackState` request option, and Go through `betafallback.WithBetaFallbackState(state)`.